The stage named **Revoke the unused credentials** closes the repair of a wrong MCP tunnel domain or ID in Claude Enterprise, and it follows deployment of the correct value. It retires the setup tokens you obtained for the correct tunnel. Where another tunnel (the wrong tunnel) was involved, it also covers tokens and the certificate authority (CA) left there, except any that the wrong tunnel's installs still use. For a research preview tunnel in claude.ai, the procedure applies only on release 3.0.0 or later.